**Planning downtime for a webhook receiver**

A team must take its receiver offline for half an hour. The receiver backs an organization webhook endpoint (beta, Claude API) that gets encryption key events, `external_key.failed` and `external_key.recovered`. Should the endpoint stay enabled or be switched off?

**Leaving it enabled.** An attempt counts as successful only with a `2xx` inside 5 seconds. Anthropic retries failures a few times over the next few minutes and then drops the event, so most of a 30-minute window lies beyond the retries. Deliveries that keep failing can also lead Anthropic to disable the endpoint.

**Switching it off.** Send `POST /v1/organizations/webhooks/{webhook_endpoint_id}` with the `anthropic-beta: webhooks-2026-10-07` header and this body:

```json
{"state": "disabled"}
```

Deliveries stop, but this is not a pause with a queue. Events for a disabled endpoint are skipped and never sent afterward. To resume, send `{"state": "enabled"}`, which also revives an endpoint that Anthropic disabled.

Both paths can lose events, so the plan ends with a catch-up:

1. Confirm that the endpoint's `state` is `enabled`.
2. List your customer-managed encryption keys and validate each one.
3. Where a key validates as `success` and no event arrived for it, stop checking, unless Messages API requests fail.
4. If you also use user profile or customer-owned storage events, check those resources too.

An outage and a re-enable are two of the occasions for catching up. The third is first adding event types to an endpoint, and a regular pass, such as once a day, belongs on the schedule as well.